Nobody on a real-estate photo-booking team dares to remove old logins, because support staff like to look up what a photographer once had connected. The home-made fix is to rename each retired login with an "OLD-" prefix, which leaves its token live.

Claude Managed Agents (beta) offers two proper ways to retire a vault, meaning one end user's collection of credentials, or a single credential inside it:

- **Archive** purges the secrets and keeps the record.
- **Delete** is a hard delete, and the record is not retained.

Whenever an audit trail has to survive, archive is the right operation, so the team swaps the rename for this call:

```
POST /v1/vaults/{id}/credentials/{cred_id}/archive
```

A whole vault is archived with `POST /v1/vaults/{id}/archive`. Archived records are left out of lists by default and come back with `include_archived=true`. Delete is reserved for records that nobody will look up again.